**Q: How do I produce the summary entries for `listSessionSummaries`? Does the Agent SDK fill in the timestamp for me?**

Build them with the helper that the Claude Agent SDK exports: `foldSessionSummary` in TypeScript, `fold_session_summary` in Python. Inside your `SessionStore`'s `append` method, call it on each batch of transcript entries to build the session's `SessionSummaryEntry`. Skip any batch whose key has a `subpath`, because subagent transcripts must not contribute to the main session's summary.

The timestamp is your job. The fold never sets `mtime`, the summary's storage write time, so stamp it when you persist the entry. TypeScript adapters pass it through the `options.mtime` argument. Python adapters overwrite the `mtime` field on the entry that the helper returns.